**Where activity from Chat and Cowork unified is reported**

Members can have Cowork's features inside claude.ai chat, a setup called Chat and Cowork unified. What they do while it is switched on is recorded in two sub-objects: Cowork activity goes in `sessions`, and chat activity goes in `chat`. Code that parses the data should allow for the parent field being absent, because it is left out wherever Chat and Cowork unified is unavailable. That parent is `chat_cowork_unified_metrics`, returned to Claude Enterprise organizations by the Claude API's beta List User Activity endpoint (`GET /v1/organizations/analytics/users`, `read:analytics` scope).